**We run MongoDB Community rather than Atlas. I assume the MongoDB (Self-Managed MCP) plugin for Claude only works with Atlas clusters, so we're out of luck?**

That assumption is mistaken. The Claude marketplace listing for MongoDB (Self-Managed MCP) says the plugin connects to any MongoDB deployment, and Community is the first one it names. The full list is Community, Enterprise Advanced, a local dev container via Atlas CLI, and Atlas clusters. Atlas clusters are therefore one of four named options. In each case the plugin reaches the database through a self-managed MongoDB MCP Server, using your connection string.